**How to prepare and generate Canva designs with the canva-creator skill**

These steps follow the canva-creator skill in Anthropic's small-business plugin. They cover the work between planning a campaign and calling `POST /autofills`, the Canva request that fills a template's fields to make a design. The order matters because, according to the skill's gotchas file, Canva silently renders empty placeholders when a field has no value or points to an `asset_id` that doesn't exist. Firing every autofill request as soon as the calendar exists can return designs with blank white rectangles in place of the photo and headline.

1. Build the content calendar.
2. Inventory every autofill field, slot by slot.
3. Upload each missing product image with `POST /v1/asset-uploads`.
4. Poll the upload job until it finishes:

   ```
   GET /v1/asset-uploads/{job_id}
   ```

   Continue until `status == "success"`.
5. Take `asset.id` from the response and put that exact ID in the image field. The `job_id` identifies the upload job, not the picture, and passing it produces a placeholder landscape in place of the product photo.
6. Confirm all field values with the owner, and check that every image field has a confirmed `asset.id`.
7. Generate the designs in parallel, with every field already populated.

For the last step, the skill tells Claude to send all generation requests in a batch at once and to present the selection after every job has completed. Producing designs one at a time would make the owner wait through N round trips instead of one.